Elias, a graduate student, runs `/copy` in Claude Code whenever an explanation is worth keeping. He has been leaving the saved files where they land and treating that spot as his notes folder. One day an older `response.md` is missing.

The `/copy` command saves those files in Claude Code's temp directory, and from v2.1.361 onward that location is covered by automatic cleanup. Claude Code deletes the saved files when their age exceeds the `cleanupPeriodDays` setting, the same limit that governs transcripts and other session data. The default is 30 days.

The fix for Elias is to move each file he wants out of the temp directory soon after saving it, for example into his thesis folder.